A gardening-advice app sends the same long plant-care handbook with every question and makes a single Claude API call per answer. Its founder wants a checklist of every possible speed-up so that none is missed.

Most latency levers won't earn a place on a given workload. They are chosen by the workload's shape, and a short list with reasons beats a complete one.

This app's shape is a long prompt read again on every call. That points to prompt caching with static content first, then trimming or deferring input the task doesn't use. Anything dynamic above the cache breakpoint reads cold. Message threads, meant for long growing conversations, are skipped for one-call tasks. The founder's own interest is reason enough to add or drop a lever, and a paid lever that fits stays listed, marked as costing more.